Claude for PowerPoint, the add-in that brings Claude into PowerPoint, had a reported problem on Windows following the September and October 2026 Microsoft 365 updates. After those updates, some users were missing their chat history and their uploaded skills in the Claude add-in. Anthropic said that it was working with Microsoft to solve the issue.